After switching its ski-resort concierge from API-timed summaries to summaries that the app requests itself, a team left the history code alone: every response still gets tacked onto the end of the list. That habit suited the old approach and does not match the new one.

The two kinds of Claude API compaction, both in beta, expect different follow-up. With compaction at a token threshold, the app appends the response as usual, and the API drops whatever came before the compaction block, which is the block holding Claude's summary. With compaction on demand, the swap is the app's job. The returned block must be placed first in `messages`, and the messages that it summarizes must be taken out, because the block replaces them. The concierge therefore has to rebuild `messages` after each compaction, with the block at the front, before sending the guest's next question.